**Q: After years of bidding on government work, my complaint is always hearing about projects too late. Does Civic IQ show anything before the RFP comes out?**

That is what Civic IQ calls pre-RFP signals. They are projects that agencies discuss in public council and board meetings. According to Civic IQ's listing in the Claude marketplace, those discussions happen "often months before a solicitation is published," a solicitation being an RFP (request for proposals), RFQ or bid. The listing says "often," so a lead of months is not promised for every project. Civic IQ is built for selling to US state and local government and searches these signals when you ask in plain language inside Claude. Signal search is part of the free plan.